**My cost report shows savings only. What's missing if speed matters too?**

*We moved some Claude API traffic to batch and now re-run failed tasks at higher effort. Management cares about the bill and about turnaround.*

Add a column for seconds. Several Claude API cost levers add latency, and you've adopted two of them. Batch processing is the leading one, and re-running failures at higher effort also lengthens the time to a finished result. A dollars-only report hides that cost. When both spend and response time matter, measure the time and present seconds beside dollars, so readers see both effects of each change. Should response time become the real constraint, the claude-api skill's `latency-optimize` workflow addresses it.